**Which handoffs preserve Claude's reasoning**

In a spreadsheet-analysis product, one chat can pass among several Claude models as questions get easier or harder. The designer wants to know which hops let the next model see how the previous one worked things out.

That work is stored in thinking blocks, and for Claude Sonnet 5.6 the rule depends on direction:

| Direction | Reasoning carries over |
| --- | --- |
| To Claude Sonnet 5.6 | Only from Claude Sonnet 5.5 or earlier, Claude Opus 5.5 or earlier, and Claude Haiku 5.5 or earlier |
| From Claude Sonnet 5.6 | Only to Claude Opus 5.6 |

A step from Claude Haiku 5.5 up to Claude Sonnet 5.6 keeps the reasoning, and so does a step onward to Claude Opus 5.6. A step back to Claude Haiku 5.5 doesn't. If the full history later returns to Claude Sonnet 5.6, the model reads its own blocks again.